`client.Beta.Vaults.Credentials.Delete` and `client.Beta.Vaults.Credentials.Archive` are two separate beta operations on a vault credential in the Anthropic Go SDK. `Delete` sends DELETE /v1/vaults/{vault_id}/credentials/{credential_id} and returns `*anthropic.BetaManagedAgentsDeletedCredential`. `Archive` sends POST /v1/vaults/{vault_id}/credentials/{credential_id}/archive and returns `*anthropic.BetaManagedAgentsCredential`. The verb, the path, the params struct and the result type all differ between them.

```go
client.Beta.Vaults.Credentials.Delete(ctx context.Context, credentialID string, params anthropic.BetaVaultCredentialDeleteParams) (*anthropic.BetaManagedAgentsDeletedCredential, error)

client.Beta.Vaults.Credentials.Archive(ctx context.Context, credentialID string, params anthropic.BetaVaultCredentialArchiveParams) (*anthropic.BetaManagedAgentsCredential, error)
```